**Checklist before training totalVI on CITE-seq data**

totalVI jointly models RNA and surface proteins, the latter measured as antibody-derived tags (ADT). The scvi-tools skill in Anthropic's Bio-Research plugin prepares an AnnData object `adata` in the ways checked below, with scanpy imported as `sc`.

- **Protein data sits in `obsm`.** totalVI expects it there, in a single AnnData object. The skill copies the RNA object, writes the protein matrix to `adata.obsm["protein_expression"]` (calling `.toarray()` first if the matrix has that method) and records the names in `adata.uns["protein_names"]`.
- **Mitochondrial genes are flagged.** The human prefix is `MT-`, and the mouse prefixes are `mt-` and `Mt-`. The flag is stored in `adata.var['mt']`.
- **Cells and genes are filtered.** Cells need more than 200 detected genes and under 20 percent mitochondrial counts:

```python
sc.pp.calculate_qc_metrics(adata, qc_vars=['mt'], inplace=True)
adata = adata[adata.obs['n_genes_by_counts'] > 200].copy()
adata = adata[adata.obs['pct_counts_mt'] < 20].copy()
sc.pp.filter_genes(adata, min_cells=3)
```

- **Protein totals and controls have been inspected.** The skill prints the lowest and highest protein counts per cell, then the mean of each control, since isotype controls should have low counts:

```python
protein_counts = adata.obsm["protein_expression"]
protein_names = adata.uns["protein_names"]
for i, name in enumerate(protein_names):
    if 'isotype' in name.lower() or 'control' in name.lower():
        print(f"{name}: mean={protein_counts[:, i].mean():.1f}")
```

- **Counts are raw.** RNA counts are preserved with `adata.layers["counts"] = adata.X.copy()`. Protein values must be raw ADT counts and must not be CLR-normalized. For data imported from Seurat, use the original assay, because `NormalizeData(normalization.method = "CLR")` transforms the counts.